**A model upgrade that leaves feature status untouched**

Changing the `model` value in a Messages API request selects a different Claude model, but it cannot make private MCP server access more mature. A team that replaces `claude-opus-4-8` with `claude-opus-5-6` keeps the same release stage for its connection to Model Context Protocol servers on its own network. The reason is that MCP tunnels on Claude Platform hold research preview status for every model, with no exceptions.